A controller named Ivan is about to type "compare revenue to the economy" into Claude Cowork. That line doesn't say why, from which data, for which period, or what should come out.

A good Claude Cowork analysis prompt leads with the goal, names the sources, sets a clear boundary on the data, and states the deliverable and where to save it. Ivan briefs Claude as he would a capable colleague, then lets it run:

```
I'm preparing for our board meeting and need to show how our growth compares to the broader economy.

- Pull our revenue figures Q1-Q4 2025 board decks
- Using Claude in Chrome to open FRED in my browser and grab GDP growth and inflation for the same quarters.
- Create a chart comparing our revenue growth to these economic indicators.
- Save the chart and a summary to my desktop folder.
```